Before changing a GrowthBook feature flag, a user may want to know its blast radius, the reach of the change across connected flags and experiments. Tracing prerequisites, reverse dependencies and linked experiments gives that assessment, and one command visualizes the dependencies:

```
/growthbook:flag-graph
```

According to the Claude marketplace listing, the tracing is the job of the dependency graph skill in the GrowthBook Skills plugin.